A collector that requires authentication needs the Claude API to present a credential, such as an `authorization` header, each time it delivers OpenTelemetry data. You register that credential with the telemetry destination, and it then goes out with every delivery. You can't read it back afterward, since reads expose only `header_names` and no values. The parameter that holds it is the `headers` map.

```json
{
  "endpoint_url": "https://gateway.example.com",
  "workspaces": { "type": "all" },
  "headers": { "authorization": "YOUR_COLLECTOR_CREDENTIAL" }
}
```